The ip-legal takedown skill in Anthropic's claude-for-legal repository gives three examples of notice-and-action regimes outside the United States: the EU Digital Services Act Art. 16, the UK Online Safety Act and the India IT Rules 2021. It says these differ materially from DMCA §512 in three respects, namely the required elements of a notice, the mechanics of counter-notices and liability for misuse. The skill also separates two questions. Copyright subsistence is multilateral under Berne, while the mechanics of enforcing a copyright are specific to each jurisdiction.